A new volunteer on a community garden's plot-booking bot notices that none of its custom tools says anything about who may invoke them. She worries they are unreachable and starts adding a line to each definition.

The extra line is optional. On the Claude API, the `allowed_callers` property restricts which callers can call a tool, and `"direct"` is the default when it is omitted. Direct means the model calls the tool itself in a `tool_use` block. Leaving the property out is therefore the same as writing this:

```json
"allowed_callers": ["direct"]
```

If she adds it anyway for clarity, two entries must be skipped. `allowed_callers` isn't available on `mcp_toolset`, the entry for the MCP connector (which needs a beta header), and the wait tool `wait_20261101` returns a 400 error when it is present.